An analyst at a brewery says her spreadsheet upload to claude.ai was turned away yesterday and asks IT to recover it and approve it. The developer who runs the upload screening service goes looking for a quarantine folder.

The brewery uses file checks, the beta part of Inference hooks for Claude Enterprise organizations, and they hold nothing to recover. With **Check files** on, a covered file gets an allow or deny verdict from the organization's AI security server before it is stored, and an upload that the check refuses isn't stored. After the verdict, the file check keeps no copy of the file or of its file frame, the payload sent to the server. The file check's own records hold no file name, label or content, so he can't look the spreadsheet up there by name either.